Three engineers take turns maintaining a Claude Gateway on Cloud Run, and the record of what Terraform has built lives on one person's laptop. Sofia, the newest of them, asks how they can share it without committing it or overwriting each other's changes.

The README of the Claude Gateway Terraform module, in the anthropics/claude-code repository, recommends a remote state backend for teams. With one configured, Terraform's state is shared, locked and kept out of git. The README warns that state holds secrets and must never be committed. Its example goes in a file named `backend.tf` and uses the `gcs` backend:

```hcl
# backend.tf
terraform {
  backend "gcs" {
    bucket = "<your-tf-state-bucket>"
    prefix = "claude-gateway/cloudrun"
  }
}
```

Sofia replaces `<your-tf-state-bucket>` with the name of her team's bucket.